**Q: Removed a plugin from our Claude Tag channel ten minutes ago. The thread I've had going since this morning still seems to have it. Sync delay?**

It isn't a delay, and waiting won't change it. In Claude Tag, adding or removing plugins and skills affects only new threads. A Slack thread that's already underway holds on to whatever set of plugins and skills it had when it began. That works in both directions: a plugin you remove stays with the older thread, and one you add doesn't show up in it. Start a fresh thread in the channel to get the current set.